**Plugin security scanning**, a Claude Enterprise setting, works forward from the moment it is enabled. It scans the custom Skills that members upload or edit afterward in claude.ai or Claude Cowork, and it passes over Skills the organization already held at that point. Certain data handling configurations exclude an organization from scanning; examples are customer-managed encryption keys (CMEK), zero data retention (ZDR) and HIPAA readiness.